**Code review: token limits keyed on the word "haiku" (Python)**

The change under review chooses a document-chunking budget for Claude API calls from the model alias:

```python
def context_limit(alias: str) -> int:
    if "haiku" in alias:
        return 200_000
    return 1_000_000
```

**Reviewer:** The substring test covers two models with different limits. The 200K context window belongs to Claude Haiku 4.5 (`claude-haiku-4-5`, full ID `claude-haiku-4-5-20251001`), which also caps output at 64K tokens. No other current Claude model has limits that small. Claude Haiku 5.5 (`claude-haiku-5-5`) is Active as well, and it has a 1M-token context window with 128K max output. This function would give Claude Haiku 5.5 a fifth of its real window and split documents that fit whole.

**Author:** Is the fallback branch right for everything else?

**Reviewer:** It is right for the current models. All current Fable, Mythos, Opus and Sonnet models have 1M context and 128K max output, and Claude Haiku 5.5 belongs with them. Claude Haiku 4.5 is the lone exception, so the family name is the wrong key. I would drop the constants and ask the Models API, which returns live values:

```python
def limits(client, alias: str):
    m = client.models.retrieve(alias)
    return m.max_input_tokens, m.max_tokens
```

Here `max_input_tokens` is the context window and `max_tokens` is the maximum output, so one call supplies both budgets. Read them as attributes, because bracket access on the model object raises `TypeError` in the Python SDK.

**Author:** Updated. The chunker now takes its budget from `limits(client, alias)`, and I added test cases for both `claude-haiku-4-5` and `claude-haiku-5-5`.